# Briefing: incident messages and aftercare in the customer-support plugin

**What it is.** The /draft-response skill belongs to the customer-support plugin in anthropics/knowledge-work-plugins, Anthropic's GitHub repository. It drafts professional replies to customers, and its ready-made templates include acknowledging a billing or account issue, answering a feature request that won't be built, communicating an outage or incident, and following up when a customer has been silent.

**How an incident message is organized.** The outage template puts the essentials under four labels. "What happened" holds a clear explanation in non-technical language. "Impact" describes the effect on that particular customer. "Status" takes one of four states: investigating, identified, fixing or resolved. "ETA for resolution" gives a specific time when one is known, and otherwise a promise in the form "we'll update every X hours".

**What the sender commits to.** Below those labels, the message offers a workaround where one is applicable. The sender writes "I'm personally tracking this", promises an update as soon as there is a resolution, and directs the customer to the status page for real-time updates. The message closes with an apology for the disruption and, if it is known, a description of what is being done to keep the problem from recurring.

**What happens afterward.** The skill's follow-up cadence governs later contact. If a meeting with the customer produces action items, notes go out within 24 hours, with another check at the deadline. General check-ins have no set schedule and happen as needed for ongoing issues. After bad news has been delivered, the agent follows up 1 week later to check on its impact and on the customer's sentiment.